**Why doesn't the Stop hook's "unpushed commits" message name the branch? And what does it say on a detached HEAD?**

The branch name is not trusted text, so the reference `Stop` hook script for Claude Code self-hosted environments (public beta on Team and Enterprise plans) keeps it out of the prompt it sends to Claude. The only value it inserts is the number of unpushed commits from `git rev-list`. To choose the wording, `stop-hook-nudge.sh` runs `git symbolic-ref -q HEAD`, which exits 1 on a detached HEAD. In that case it asks Claude to create a branch and push it to the remote repository. Otherwise it refers to "the branch checked out in the project directory" and asks Claude to push those changes.